**Q: I'm writing my first protocol with the template in Anthropic's clinical-trial-protocol skill. For sample size, I just put down how many people I plan to enroll, right?**

That is not enough. Section 9.2, Sample Size Determination, of `FDA-Clinical-Protocol-Template.md` in the anthropics/healthcare repository asks for the number of participants to recruit, to screen and to enroll so that the study has adequate power to test its key hypotheses. The numbers also need support. The template tells investigators to provide all information needed to validate the calculations, and all information needed to judge whether it is feasible to enroll and follow the necessary number of participants.